Fatima's script auto-approves every question an MCP server asks in Claude Code. Since she added it, the server's sign-in page never opens in her browser.

Sign-in requests are a different kind of question. Her script is an `Elicitation` hook, which runs when an MCP server requests user input mid-task. Browser-based authentication uses URL-mode elicitation, which arrives with `"mode": "url"` and a `url` field. Among the input fields:

```json
{
  "hook_event_name": "Elicitation",
  "mcp_server_name": "my-mcp-server",
  "message": "Please authenticate",
  "mode": "url",
  "url": "https://auth.example.com/login"
}
```

A hook that returns `accept` for a URL-mode request skips the dialog, so the URL never opens. Fatima's script should read `mode` first. When it is `"url"`, the script should print nothing and exit 0, which leaves the request to Claude Code's dialog, where she can respond herself.